**Q: A project came over from standalone Claude Design and I want a clean redo. Can I delete the artifact and run "Move everything" again?**

That won't bring it back. Moving several projects at once, including with "Move everything," skips any project that has already moved to Claude, even after its artifact is deleted.

Deleting has other costs. Links to the artifact stop working, and anything that existed only there is lost, including changes, comments, and sharing set in Claude. If someone else owns the artifact, such as your Primary Owner after the project's owner left the organization, deleting it means the project can't be moved again. All that remains is the read-only copy in the standalone version and its download.